**What a weekly metrics digest in Slack depends on**

A marketing team that checks the same campaign numbers every Monday can have Claude post them to Slack on a schedule:

```text
@Claude every Monday at 9am Eastern, post last week's campaign metrics as a chart: signups by campaign, week-over-week change, and a two-line note on anything unusual.
```

The message names a timezone because schedules run in UTC. Those numbers come from queries, which require the channel to be linked to something like Snowflake or BigQuery. In Claude Tag, that link is a data warehouse connection.